**How much time did Claude Code save PwC on legacy code analysis, and where did the savings come from?**

PwC partner Ussama Baggili told Anthropic that what used to be six weeks' worth of engagements had come down to about two and a half days. He traced the difference to the discovery process, which typically required significant effort: collecting and manually reviewing documentation, interviewing stakeholders, reviewing findings, iterating over interim deliverables and shaping the recommendation. With Claude Code, Baggili said, the agent can perform the majority of these activities, which is a claim about most of the work and not all of it. He added that this had made PwC very credible with clients.